Omar's interactive fiction game sets sampling knobs on every request and gives the model a fixed allowance of tokens for reasoning. He wants to move to Claude Opus 4.8 and suspects that changing the model name alone won't be enough.

The `migrate` subcommand of the `claude-api` skill, bundled with Claude Code, covers breaking parameter changes like these. For Claude Opus 4.8 and Claude Opus 4.7 it removes `temperature`, `top_p` and `top_k` from requests. It also converts the budgeted form of the `thinking` setting to the adaptive form:

```text
Before: thinking: {type: "enabled", budget_tokens: N}
After:  thinking: {type: "adaptive"}
```

The converted setting has no `budget_tokens` field. Omar types `/claude-api migrate`, names the files and Claude Opus 4.8 as the target, and reads the skill's explanation of each change as it edits.